An environment key gives a worker access to exactly one environment in self-hosted Claude Managed Agents: that environment's work queue and that environment's sessions. Its holders are your workers that poll the server. A worker is an `ant beta:worker` command or an SDK worker, and it takes work from the server and runs the agent's shell and file tools in your sandboxes. The admin CLI, `cma-server-admin`, creates environments together with their environment keys.